**Q: Reading the Linear bridge for Claude Managed Agents in claude-quickstarts, I see the route signature covers the Claude session ID as well as the Linear IDs. My guess is that this stops someone from pasting a valid signature onto a different session. Correct?**

Yes, that is the reason, and it is deliberate. The bridge stores the HMAC `linear_route_sig` in session metadata, and metadata is readable by the same people who can forge it: anyone holding credentials for the Anthropic workspace. A signature over the route alone, meaning just the Linear session ID and organization ID, could be read from a real session and copied onto another one. With the Claude session ID inside the signed text, the signature is tied to the session it was issued for.